Potential gains of 20-30% in productivity, speed to market and revenue, according to PwC, are among the opportunities that leaders need to grasp before adopting AI. Anthropic pairs that figure with difficulties that leaders must understand as well, among them large upfront investments, cultural resistance and barriers to organizational change. Approving the initiative once is not enough, because executives have to keep supporting it through implementation problems. Anthropic's Enterprise AI Transformation Guide calls this executive alignment and describes it as critical.